Fatima is building a support product on the Claude API, with Claude Code as her coding assistant. She has two open questions: how refused requests affect her bill and her limits, and how to track her Managed Agents resources in git instead of in a notes document.

The `claude-api` skill in Claude Code covers both, and version 2.1.282 (September 24, 2026) updated it on these points. A mid-stream refusal, one that comes after output has started, was described as billing at normal rates. A pre-output refusal, one that comes before any output, was described as counting against rate limits; for its billing, the skill linked to the "How refusals are billed" docs. To keep Managed Agents resources as version-controlled files, the updated skill recommended this command:

```
ant apply
```